An administrator at a regional retail chain must tell department heads who has completed their Claude training. She has been emailing employees one by one and keeping a spreadsheet. One department head also wants to see which questions people put to Claude during lessons, to learn where they get stuck.

Organization reports in Claude Academy replace the spreadsheet, and they come with a CSV download. They show the courses each user enrolled in and their status, the user's email address or Claude account ID, and the dates the user enrolled, finished, and earned a badge.

The second request can't be met this way. Claude in Academy, the Team and Enterprise setting, lets users ask Claude questions while learning, but the reports, including the CSV download, don't show what users asked Claude.